Wen, a freelance developer, has just finished a scheduling site for a yoga studio, and it has no automated checks at all. He wants to know whether he and his coding agent could set up testing from nothing.

He finds his answer in the mabl plugin in the Claude marketplace. The plugin is the MCP server for mabl, a test automation harness, and its listing says it enables users and their coding agents to author automated end-to-end test suites. Its creation tools include these eight:

```
create_mabl_application
create_mabl_branch
create_mabl_credentials
create_mabl_data_table
create_mabl_environment
create_mabl_flow
create_mabl_plan
create_mabl_test
```

Each name starts with `create_mabl_` and ends with the kind of mabl item it concerns: application, branch, credentials, data table, environment, flow, plan, or test. Wen can add the plugin with "Add to Claude" at https://claude.com/marketplace/plugins/mabl.